Delete Environment is a beta endpoint of the Claude API that removes one environment, chosen by its ID. The request uses the HTTP method `DELETE` on the path `/v1/environments/{environment_id}`, where the placeholder is replaced with the identifier of the environment to remove. When the call succeeds, the API answers with a confirmation of the deletion.

```
DELETE /v1/environments/{environment_id}
```